A small business planning stock ahead of a busy period faces a choice between adjusting the order for the season and asking the owner how demand usually moves. Whichever route is taken, the owner also needs to be told which one it was. Anthropic's Small Business plugin (GitHub repository anthropics/knowledge-work-plugins) sets out guidance on those questions in `reference/seasonality.md`, a file belonging to its inventory-planner skill.